A newly hired advisor starts a review and tells Claude that nothing is hooked up for risk analytics, unaware that an operations colleague connected a platform last week. The portfolio-rebalance-review skill in the Claude for Financial Advisors plugin doesn't let that remark settle the matter. For Step 2b (Portfolio Analytics), it tells Claude to look for the analytics platform's tools by the platform's own name, for example BlackRock Advisor Center, and never by a guessed `mcp__*` prefix. An advisor saying nothing is connected is not the check, so Claude is to run it anyway. If the tools are found, the analytics step runs as part of the review rather than as an offer. When the step needs a new saved portfolio, the one thing it waits on is the advisor's agreement to that save.